**`kubectl apply`, Kustomize and MCP tunnel certificates**

`kubectl apply` and Kustomize can deploy the Claude Enterprise MCP tunnel stack only with the **Your own server certificate** option, in which you create a dedicated certificate authority (CA) and issue and renew the certificate. A second restriction covers several clusters that share one CA. Such a setup needs either **Your own server certificate** or **Your own CA**, and it can't use the **Setup token** option.